Searching for a file upload or administrative action from before an organization first enabled Anthropic's Compliance API finds nothing, because no backfill takes place. An event dated before enablement can still show up in one case, when the organization is enrolled in Access Transparency, since Access Transparency events are captured whether the Compliance API is on or off. Apart from that case, first enablement is the earliest point covered by the Activity Feed, the API's log of organization activity.